# Letter to a new teammate: arranging prompts for Claude prompt caching

Welcome aboard. Before you touch our Claude Messages API requests, here is how we arrange them for prompt caching, the feature that lets the API resume from a prompt prefix it has already processed. A block carrying the `cache_control` parameter is an explicit cache breakpoint.

Start with order. The API assembles a cache prefix from `tools`, then `system`, then `messages`, and every level rests on the levels ahead of it. Anything static therefore goes to the front: tool definitions, system instructions, context and examples. We set `cache_control` where that reusable material stops.

Next, know what the marker does. One marked block produces one cache entry, a hash covering the whole prompt from its beginning through that block. Earlier blocks get no entries of their own. The hash is cumulative, so rewording the marked block, or anything ahead of it, yields a different hash on the following request. Altering a tool definition changes the hash for a breakpoint down in `system`.

That behavior gives us our placement rule. Look at the group of requests that should share a cache, find the last block whose prefix is identical in all of them, and mark it. When a prompt finishes with something variable, such as a timestamp, per-request context or the incoming message, the marker stays on the final static block and never goes on the variable one.

You are allowed up to 4 breakpoints in a request, though many prompts need just one, at the end of the static content. Automatic prefix checking then locates the longest prefix that some previous request has already written to the cache.